Suppose an agent should receive its first instruction the moment its session exists, with no separate send step. In Claude Managed Agents (beta), a Python developer writes the instruction as a `user.message` event and includes it in the create request next to the IDs of an existing agent and environment:

```python
session = client.beta.sessions.create(
    agent=agent.id,
    environment_id=environment.id,
    initial_events=[
        {
            "type": "user.message",
            "content": [
                {"type": "text", "text": "List the files in the working directory."}
            ],
        },
    ],
)
```

The argument responsible for starting the work is `initial_events`.